**`toolset_name` on computer use results**

`toolset_name` identifies the toolset that a call belongs to, and for Claude's computer use toolset, `computer_toolset_20260801`, its value is `"computer"`. It appears on the `tool_use` blocks of member calls such as `screenshot` or `left_click`, and your application must echo it back. Add this field to every `tool_result` that answers a member call:

```json
"toolset_name": "computer"
```

Those results may contain only `text` and `image` content.